# The `compatibility` field in Agent Skills

`compatibility` is an optional field in the YAML frontmatter of an Agent Skills `SKILL.md` file. It indicates environment requirements such as the intended product, required system packages or network access, and must be 1-500 characters if provided. Include it only when the skill has specific environment requirements; most skills do not need it.

```yaml
compatibility: Designed for Claude Code (or similar products)
```

```yaml
compatibility: Requires git, docker, jq, and access to the internet
```

```yaml
compatibility: Requires Python 3.14+ and uv
```